A film festival's scheduling tools have an off-season deployment that handles no traffic, so it can't be tried out. The developer wonders whether that blocks cleanup of an old signing authority, and whether a swap that halted because both slots were full blocks it too.

Neither does. A certificate authority (CA) on a Claude Enterprise MCP tunnel is revoked only when no replacement is under way and each install passes a tool call test on the CA that stays. An install needs no test if it serves no requests, or if its CA is revoked or expired. Its CA remains on the list of CAs in use, though, so the off-season install's fingerprint stays.

A replacement that stopped at the limit of two CAs isn't counted as under way. An Owner revokes only a CA missing from the list. Research preview tunnels qualify from release 3.0.0 onward.